Sending a request larger than 200K tokens takes no special step, and code that still includes the beta header for long context can stay as it is, because the header is simply ignored. Anthropic made such requests work automatically and removed the header requirement when it brought 1M context to general availability for Claude Opus 4.6 and Claude Sonnet 4.6.